Processing attendance after a Zoom meeting is the last of four steps, and it happens when the `meeting.ended` webhook arrives. Before that, the `meeting.started` webhook triggers tracking of the meeting. Two calls set this up: a one-time subscription to both events, followed by creation of the meeting over the REST API.

```javascript
await updateWebhookSubscription(token, ['meeting.started', 'meeting.ended']);
const meeting = await createMeeting(token, { topic: 'Team Standup', type: 2 });
```

The partner-built Zoom plugin for Claude, in Anthropic's `knowledge-work-plugins` repository, presents this sequence in its webhooks subscriptions reference as the example "Meeting creation with event tracking".